A developer at a ticketing company is writing two jobs. A nightly report shows which repositories Claude can use from Slack, and a deployment step changes that set. He needs to know which credentials to request from his administrator.

Both jobs use the Claude Tag API, a beta limited to Claude Enterprise organizations, to work with a Claude Tag Bundle. A Bundle gives Claude access to GitHub repositories wherever it is attached in Slack, through a write access list and a read-only list.

On top of the general Claude Tag API prerequisites, he needs an Enterprise Admin API key, placed in `ANTHROPIC_API_KEY`. The `read:claude_tag` scope lets the key read the lists, which is what the report does. The `write:claude_tag` scope lets it change them, which the deployment step requires. Each request also identifies the Bundle by its ID, which starts with `capp_`, as in `capp_011CZkZjLP1cWxj5EtMmdgbq`.